Between property showings, a real estate agent named Lucia lives in her inbox and her usual messaging apps. She would like to send her AI assistant a quick request from there, the way she emails a colleague, instead of opening a separate app.

For Claude Duet, Anthropic's proactive agent for work, broader support for this was described as in progress at launch. In its December 10, 2026 announcement, Anthropic said it was working to add the ability to email and message Claude Duet on more of the platforms people use. It didn't name those platforms or give a date.

At that point, the ways in that Anthropic listed were the Claude Duet app for iOS, Android, or Mac, and claude.ai/duet on the web. There Lucia can message it in one ongoing conversation, much as she would a teammate.